**How to Run the Seven Valuation Sanity Checks**

Task 3 (Valuation Analysis) of the initiating-coverage skill in the anthropics/financial-services repository tells Claude to always perform seven validation checks on a valuation. Each one is framed as a question, and they are listed in this order.

1. **Historical multiple.** Compare the implied multiple with the company's historical trading range. Where the two are out of line, explain why.
2. **Peer comparison.** Decide whether fundamentals justify the premium or discount to peers by checking growth, margins and market position.
3. **Implied growth.** Work out what growth the market is pricing in at the current price, then judge whether it is reasonable given the company's trajectory.
4. **Market cap reasonableness.** Ask whether the total market capitalization makes sense given company size and peers, and whether the company would be too large or too small relative to its industry.
5. **Terminal value.** In the discounted cash flow model, confirm that terminal value (the value of the years beyond the forecast) is below 60-70% of total enterprise value. Above 70%, the projections may not be long enough.
6. **WACC reasonableness.** Check that the weighted average cost of capital, the model's discount rate, sits in a reasonable range for the type of company.
7. **Implied returns.** Calculate the internal rate of return (IRR) from the current price to the price target over 12 months, and ask whether it is consistent with the recommendation rating.

Completing these checks is itself an item on Task 3's overall valuation quality checklist. The repository states that its agents draft analyst work product for review by a qualified professional.